A podcast-transcription company defines its Claude setup as infrastructure code. After upgrading, an engineer fixed the single error that the plan step reported and assumed the migration was finished. The next plan proposed destroying a resource that nobody had touched.

This matches the breaking change in the Anthropic Terraform provider release noted on December 15, 2026: some arguments and attributes became objects. The change fails in two ways. Setting one of them as a string stops `terraform plan`, which is the error the engineer already fixed. Comparing one with a string gives no error at all, and Terraform can then change, destroy, or create resources.

A clean plan run therefore proves little. Search the configuration for conditions that compare provider attributes with strings, and read the planned actions before applying. The provider's changelog at https://github.com/anthropics/terraform-provider-anthropic/blob/main/CHANGELOG.md has the full list and the steps.